API requests that stop partway through a billing cycle can mean that a Claude Console organization has spent its plan credit and holds no other credits. No overage lands on the Claude subscription in that case. Service resumes with the next monthly grant, or sooner by buying credits or enabling auto-reload in the Console. This is how the monthly API credits of Max, Ultra, and Team plans behave when exhausted.